Morgan Stanley professionals remain accountable for oversight, controls, and outcomes in both businesses where the firm uses Claude-powered agents: its finance function and Morgan Stanley Fund Services, which administers hedge funds. Anthropic's article of December 18, 2026 also looked ahead, saying that shared technology, testing, and monitoring will let teams build on existing agents rather than start from scratch each time.